**Code review flagged an "unnecessary" read before our upload**

*A teammate's publish job for the Claude Platform Plugins API stores the plugin's `latest_version_id` in a variable right before Create a version. On the happy path nothing uses it. Can I delete that line?*

Keep it. That value is the baseline for the unhappy path. If Create a version ends in a `5xx` or its response is lost, you list the plugin's versions and examine only those newer than the saved `latest_version_id`, since those appeared after your upload began. The ID has to be captured before the call, because the upload itself may add a version. Without it, you fall back on looking at versions created since your first attempt. Reads like this need a key with a read scope alongside `write:plugins`.